# Design Note: Data Exfiltration Risk with the Web Fetch Tool

**Context.** The web fetch tool on Claude Platform retrieves webpages and PDFs for Claude. Turning it on where Claude handles untrusted input next to sensitive data creates a data exfiltration risk, meaning that data could leave the environment. The tool should be used only in trusted environments or with non-sensitive data.

**Built-in safeguards.** Two rules apply. First, a URL that occurs only in Claude's own output cannot be fetched; it must have appeared earlier in a user message, a client-side tool result, or a previous web search or web fetch result. Second, Claude cannot fetch a URL that seems to carry a credential, such as a password or API key, unless the system prompt or the text of a user message contains that credential. These rules minimize the risk, but residual risk remains and needs careful consideration.

**Controls available to the developer.**

1. Disable web fetch entirely.
2. Set `max_uses` to limit the number of fetches in one turn.
3. Set `allowed_domains` so that only known safe domains can be fetched.
4. Set `url_sources` so that client-side tool results no longer count as a URL source.

**Limits of `max_uses`.** With Resumable Messages, a beta feature, a turn resumed through a resumption token can exceed `max_uses`. A design that resumes turns should therefore not treat the parameter as an absolute ceiling. In Managed Agents, web fetch is on by default in the agent toolset and comes without `max_uses` (and without `citations` or `cache_control`), so that control is one for Messages API requests.